**Where to find the size and hash of deleted memory content**

To learn how large a removed memory was, or what its SHA-256 hash was, read the version just before the deletion in the memory store's history. That earlier version keeps both values while it is retained. The entry for the deletion itself is no help, since `content_size_bytes`, `content_sha256` and `content` are all `null` there. In results from List Memory Versions, a beta Claude API endpoint, that entry is the memory version whose `operation` is `deleted`.